**Q: My recollection is that fraud by senior management points to a material weakness even when the amount is tiny. Does the audit-support skill in Anthropic's finance plugin treat it that way?**

Yes. The audit-support skill lists identification of fraud by senior management, of any magnitude, as an indicator of a material weakness, meaning a reasonable possibility that a material misstatement will not be prevented or detected on a timely basis. It lists four other indicators:

- Previously issued financial statements are restated to correct a material error.
- The auditor identifies a material misstatement that the company's controls would not have detected.
- The audit committee's oversight of financial reporting is ineffective.
- A pervasive control, either entity-level or an IT general control, has a deficiency affecting multiple processes.